**Capping lists and cutting Claude off at a marker**

A list that should not run too long, output that should end at a delimiter or marker, a format that should stay consistent, and a reply that should not grow overly long share one need: control over where Claude's response ends. Supplying strings that halt generation when Claude produces them addresses all four cases. The Claude Academy course on Claude with Google Cloud's Vertex AI recommends stop sequences, set through `stop_sequences`, for these jobs.